**As long as I return a Claude thinking block byte for byte, I can freely rewrite my system prompt or tool list between requests, right?**

Not on every model. On models with preserved thinking, a thinking block depends on more than its own contents. It is also tied to what came before it in the request: the system prompt, the tools and the earlier messages. An untouched block is therefore only part of the picture on those models.

The Claude API's prefix checks on thinking blocks define what counts as a change to that preceding context. If your application swaps tools, edits the system prompt or rewrites old messages mid-conversation on such a model, review those checks first.